A seller who wants an account brief from Claude Cowork to begin with who is in the room needs contact data, along with firmographics (facts describing the company) and recent signals. Connecting Apollo gives Claude those three inputs. Account research does not require the Apollo connector, so the step can be left out.